Marisol runs a small bakery and drafts supplier emails and menus with Claude. One morning she notices an offer in her account saying she can get some usage back at no cost, and she wonders whether this is a standard monthly perk she can count on.

What she has is a Claude limit reset. Anthropic gives limit resets occasionally, and only to eligible plans, so Marisol shouldn't plan around a regular schedule of them. What a reset restores depends on which kind the offer shows. A five-hour reset refills the five-hour session limit. A weekly reset refills the weekly usage limit. A Fable limit reset returns weekly usage spent on Fable models and also refills the five-hour limit if the account has one. Marisol should check which type she holds before deciding when to use it.